In an interactive coding session, a person following along wants to hear from Claude Fable 5.2 as often as practical. Two measures used together increase those updates. One is a harness reminder, sent as a turn-scoped system message (beta) once several steps pass in silence. The other is the intent-signaling system prompt text, which asks for a line before starting, short notes during work, and a standalone recap, and is intended for human-in-the-loop use. With both in place, gaps of several tool calls between updates remain normal.